# Worked example: identifying Nike's latest quarter with the earnings-analysis workflow

This example applies the workflow of the earnings-analysis skill, from the earnings-reviewer plugin in Anthropic's anthropics/financial-services repository, to Nike.

Claude is told to begin by writing the date, as in the workflow's sample line "Today is October 29, 2024." It then searches the web. The suggested pattern `[Company name] latest earnings results` becomes "Nike latest earnings results," a query the workflow says returns the most recent quarter reported. Two other patterns are offered: `[Company name] most recent quarterly earnings` and `[Ticker symbol] earnings latest quarter`.

Once search has identified the quarter, the fiscal calendar gives it meaning. According to the workflow, Nike's fiscal year ends in May, so Q1 is Jun-Aug, Q2 is Sep-Nov, Q3 is Dec-Feb and Q4 is Mar-May. A Nike release labeled Q1 therefore covers June through August, while Q1 at a calendar-year company covers January through March (followed by Apr-Jun, Jul-Sep and Oct-Dec). Many companies state their fiscal year in the release header, and `[company] fiscal year calendar` is the search to run if needed.

Before moving on, Claude has to complete the mandatory verification checklist. For Nike, that means confirming that the date was written down, that the search used "latest" or "most recent," and that the release date was found and falls within 3 months of today. It also means having seen the actual press release and having opened and read the earnings materials. Knowing Nike's calendar does not replace these checks, because the checklist requires that the quarter not be assumed from today's date alone.